Project tags in Claude Enterprise (beta) attach a reporting category, such as `cost_code`, and a value, such as `CC-1042`, to a project. They have no lock. Anyone with "Can edit" access to a project can change its tags, and can also clear a tag unless that tag is marked as required. One exception covers the new version of projects (beta), where only the project's creator can tag it. A changed tag doesn't move past spend: usage stays under whatever tag the project had at the time.